A zero in the eval results of a Claude-powered app does not always mean a wrong answer. If the transcript shows exhausted retries, a stall ceiling being hit, or an empty output, the infrastructure failed and the harness (the code running the eval) scored the failure where another harness would have errored. Settle how to treat these cases first, and compare scores only afterward. In hill-climbing they are called scored-in zeros and are categorized as harness / infra failures.